An organization owner's decision to put a Slack workspace or channel on a restricted runner pool breaks Terraform applies for it until the configuration catches up. To repair it, read the pool's identifier, which begins with `ccpool_`, from the Claude Tag data source for that channel or workspace, where it appears under `settings.environment_id`. Then declare it on the resource. Claude Tag (beta API, Claude Enterprise organizations only) expects the value in the setting named `environment_id`.